**`disable-model-invocation` and `user-invocable` in Claude Code skills**

`disable-model-invocation` and `user-invocable` are frontmatter fields that control who can invoke a Claude Code skill. By default, both you and Claude can. This line means Claude can't invoke a skill like `/deploy` on its own:

```yaml
disable-model-invocation: true
```

This one makes Claude the only party able to invoke the skill:

```yaml
user-invocable: false
```